An HR partner named Wen is writing a job description for an employee who left a sales quota behind to build internal tools. She wants to know what such a person does day to day at another company.

Anthropic's June 5, 2026 article "How one Anthropic seller rebuilt his team's workflows with Claude Code" describes one case. It says that the role of Jared Sires had changed alongside the tooling he built. As a GTM Architect (GTM means go-to-market), he sat in design conversations with product engineers and helped shape new tools for Anthropic's sales team.

The tools came first. Sires, a former account executive with no coding experience, used Claude Code to create CLAFTS, a Gmail application that drafts replies to customer emails, and later packaged his tools as a Claude Cowork plugin.